The onboarding sheet from a moving company's dispatch vendor lists values for `iss`, `aud` and `sub`, and says signed tokens must expire within two minutes. The developer has to map that sheet onto Claude's stored login.

An `oauth2_jwt_bearer` credential in the Claude Tag API (beta, Claude Enterprise organizations only) has a field for each claim of the JSON Web Token (JWT). `issuer` sets `iss` and `audience` sets `aud`; both are required. The optional `subject` and `scope` set `sub` and `scope`. The optional integer `jwt_lifetime_seconds` controls how long the JWT is valid. It defaults to 300, so the developer sends `120`.

One caution applies to `scope`: Claude Tag sends it only inside the JWT. If the dispatch service doesn't read it there, the access token may carry more or less access than the developer requested.